Priya runs identity for a state agency and has a problem with analysts who belong to two directory groups at once, "Research" and "All Staff". Each group is mapped to a different seat tier, and she wants the Research tier to win.

In Claude for Government, she controls this with the order of directory groups on the tenant's Identity and access page. Groups that her identity provider has pushed over SCIM, the standard protocol for syncing users and groups, appear there with their member counts. The order she sets is the priority used for seat-tier mappings and for group-level configuration on the Config page.

Reordering has a prompt effect. It can change the seat tier of members who belong to more than one group mapped to a seat tier in their organization, without waiting for the next directory sync. Priya should check who has overlapping memberships before she moves a group.